**The Product Counsel Practice Profile: What It Records**

The product-legal plugin in Anthropic's claude-for-legal GitHub repository is set up by a skill called cold-start-interview. Its lasting output is a document titled "Product Counsel Practice Profile", saved as plain text at `~/.claude/plugins/config/claude-for-legal/product-legal/CLAUDE.md`, where the user can open and edit it. The template has eleven headings: Who we are, Who's using this, Available integrations, Outputs, Launch review process, Review framework, Risk calibration, Marketing claims, Escalation, Connected systems and Seed reviews.

"Who we are" describes the company. It states what the company makes, whether it is consumer or B2B, who regulates it, which international regions it operates in, and whether any consent decrees or active matters exist. Company stage comes next, followed by investor-driven risk overlays such as board reporting, D&O constraints and public-company disclosure gating, and then the jurisdiction footprint. Risk appetite is marked conservative, middle or aggressive, with room for deviations in specific categories. Two entries capture what the user said: "what keeps us up at night", in their own words, and the question the general counsel (GC) always asks.

"Who's using this" describes the person. One of three roles is chosen: Lawyer / legal professional, Non-lawyer with attorney access, or Non-lawyer without attorney access. For a non-lawyer, an attorney contact is also filled in.

"Review framework" lists the categories checked on every launch. The skill instructs Claude to draw them from the interview and the seed documents, meaning the company's own past launch reviews. Where the company has categories, those are used. Where it has none, Claude offers the 7-category framework from the plugin's launch-review skill.